`credential_types` is an optional array on the `mcp_directory_server_updated` activity in the Claude Compliance API activity feed, returned by GET `/v1/compliance/activities`. The activity itself records that the organization changed its MCP directory listing. When the change was a credential action, such as storing, replacing or removing a sign-in credential, `credential_types` lists the kinds of credential that changed. Each entry is one of `client_id`, `client_secret`, `header` or `unspecified`. The array holds kinds only: credential values, client IDs and header names aren't recorded.